**Slow handlers look like failures**

Jonas built an endpoint that runs his whole triage routine before replying to each incoming event. The work succeeds, yet the same deliveries come back and the subscription reports `lastError: "timeout"`. He went looking for a setting to make the MCP server wait longer.

The Model Context Protocol Events Extension (SEP-3415, created 2026-10-05, status Final) has no such protocol parameter. How long a server waits for a webhook response before it marks the attempt failed and retries is a server implementation detail. A timeout on the order of 5 seconds is common.

Endpoints SHOULD respond quickly, in this order:

1. Verify the signature, which is mandatory before processing.
2. Durably accept the event by persisting or enqueueing it.
3. Return `2xx`.
4. Do the heavier processing asynchronously.

Jonas moves triage into a background worker that reads from the queue.